A couple of the top 100 skills on skills.sh, the agent-skill registry, were written by a marketer with no coding history before he started using Claude Code. One skill he produced captures his whole marketing knowledge, including SEO, audits, backlinks and when to look for what. He stood out as one of the few authors from outside developer tools and frameworks. The account comes from Vercel's Andrew Qu, who built skills.sh and counted this marketer's work among his favorite skills in a Q&A with Anthropic.